Two kinds of documents feed a ski resort's guest assistant: a permanent piste map and daily snow reports. Inspecting them, the developer sees `null` in one field of the map's record and worries that the map is about to disappear.

In the Files API, that field is `expires_at`, and `null` means the file was uploaded without `expires_in_seconds`, the upload form field that sets a lifetime. Such a file persists until someone deletes it with `DELETE /v1/files/{file_id}`. The snow reports, uploaded with that field, show an RFC 3339 timestamp in `expires_at` instead.

The value can be checked from Python:

```python
file = client.files.retrieve_metadata(file_id)
print(file)
```

A colleague's older script shows no `expires_at` at all. It still sends the `files-api-2025-04-14` beta header, and the field is returned only on requests that omit that header.